# Alert rules for an app that bills customers through the Claude API

An app using linked billing (beta) charges Claude API requests to customers' Claude organizations. Grouping its alerts by HTTP class hides what to do next, so these four rules group them by response instead.

**Rule 1: 503 `overloaded_error`. Alert only after retries run out.** The client retries with backoff and treats any `retry-after` header as the minimum wait. These requests were not served and not billed, since the Claude API couldn't confirm whether it can bill the customer. Leave self-paid traffic in the count, because a request that bills no customer gets the same 503 when your organization's billing settings can't be read.

**Rule 2: 429 `enforced_spend_limit_reached`. Alert on the first one and stop retrying.** Your organization has reached its usage tier's monthly spend cap. Resending is wasted effort, including as a request that you pay for. Someone must request a higher cap, or traffic waits for the next month (UTC).

**Rule 3: a rise in `400 invalid_request_error` with no error code. Notify the team that owns the request code.** Among the causes to inspect:

- `billing_policy` was sent without the `user-profiles-billing-2026-10-01` beta header. Add the header.
- A `billing_policy` field is missing or invalid. Correct it.
- `anthropic-user-profile-id` holds a malformed ID, or one that isn't among your organization's user profiles. Send the customer's user profile ID.

**Rule 4: 401 `authentication_error` and 403 `user_profile_billing_not_authorized`. Chart them together per customer.** A connection is the record that ties a customer's organization to your user profile. Once it ends, each request with its access token can draw either error, in no fixed order, so two separate alerts could report one event twice. A 401 alone can also mean only an expired or replaced token.